`claude_code.api_request_body` is an OpenTelemetry event that Claude Code logs for API request attempts when the `OTEL_LOG_RAW_API_BODIES` environment variable is set. Its `event.name` is `"api_request_body"`. It includes `model`, the model identifier from the request parameters, and `query_source`, the subsystem that issued the request, for example `"compact"`. The variable takes `1` for inline mode or `file:<dir>` for file mode.

```bash
export OTEL_LOG_RAW_API_BODIES=1   # inline mode
```